Enterprise Frontier Safeguards (EFS, in beta) on Claude Platform on AWS has two platform-specific details. Customer-managed encryption keys are available there with AWS KMS. Access Transparency, which records access to covered data by Anthropic personnel, turns on for one workspace at a time, so having it on in one workspace says nothing about the others.